Two engineers at an online school disagree about how their app should learn that a class has started. One can expose a public endpoint, the other would prefer not to, and both want sample code from Zoom.

Besides its OAuth samples, the `build-zoom-rest-api-app` skill in the Zoom plugin for Claude (anthropics/knowledge-work-plugins) lists three more official Zoom repositories under github.com/zoom. `webhook-sample-node.js` is the webhook sample, `websocket-js-sample` is the WebSocket sample, and `rivet-javascript` is the Rivet library.

The skill describes webhooks as real-time event notifications for 100+ event types, and WebSockets as persistent event streaming without public endpoints. The first engineer can therefore study https://github.com/zoom/webhook-sample-node.js, while the second can study https://github.com/zoom/websocket-js-sample. The Rivet library is at https://github.com/zoom/rivet-javascript.